Visitors to a moving company's website abandon its long price-estimate form halfway through. The company already has an API that calculates quotes, and a developer wants customers to reach a price by chatting instead.

Tool use on Claude Platform fits here: Claude requests a call to a tool such as a quote generation API and then works with the response. The car insurance chatbot in Anthropic's customer support agent guide shows the flow. Once the customer expresses interest in a quote, Claude asks questions to determine eligibility and the appropriate quote, adapting them to the customer's responses. Claude then sends a request to use the quote generation API tool, along with the necessary information it collected. It receives the tool's response, synthesizes that into a natural reply, and presents the quote. The moving company can follow the same sequence with its own quoting API.